**Our repo uses PR Steward, and I can't switch on Auto-fix in Claude Code. I figured I could get around the toggle by just asking Claude in chat. Will that work?**

Not for a pull request that PR Steward is watching. Auto-fix is the Claude Code cloud feature in which Claude watches a PR and responds to CI failures and review comments, and PR Steward affects it in two ways. In a repository where PR Steward works on your pull requests, the **Auto-fix** toggle is unavailable, so what you see is expected behavior. A request to auto-fix a pull request that PR Steward is watching also fails, so asking in the conversation doesn't bypass the restriction.